A product that runs as a web app, as a macOS app or in a terminal can be recorded for a demo video made by Claude. The wording on the claude.com plugin marketplace is "product demos recorded from your web app, macOS app or terminal", and the plugin that this phrase describes is Video Creation Skills, which produces branded, narrated videos.